A ski resort's lift-status assistant needs newer container images before the season opens, and the developer's plan is to type the new image references in by hand and launch a second set of containers.

With an MCP tunnel in Claude Enterprise on one Docker Compose host, the no-gap change (a second Compose project started before the first one stops) begins with making the change, and the starting point depends on what is changing.

For new images, begin with the "Upgrade to a new release" procedure. It verifies and prepares the release and sets the images before it hands over to the no-gap steps. That is the resort's path.

For a settings edit, change the files in `config/` inside the install's deployment directory, unless that is already done. Either way, the change is in place before the second project's `mcp-proxy` starts, and the method's four conditions must all hold.